**Guzzle's `'read_timeout'` and who raises its error**

`'read_timeout'` is set on the Guzzle client, next to `'timeout'` and `'stream'`, to limit a stall in the middle of a stream when using `createStream()` in the Claude API PHP SDK. It complements `'timeout'`, which covers only the wait for the response to start. The error it triggers originates in the HTTP client, not in the SDK.

```php
use GuzzleHttp\Client as GuzzleClient;

$options = [
    'streamingTransporter' => new GuzzleClient([
        'timeout' => 5.0,
        'stream' => true,
        'read_timeout' => 10.0,
    ]),
];
```